Suppose the card used for a standard Claude API account needs attention and the developer also wants more credits. Both errands lead to one location, because payment methods are managed in the same place that credits are purchased. That location is the Claude Console's Billing page, found at `platform.claude.com/spending/billing`.